**Environments, not runners, receive sessions**

A self-hosted environment in Claude Code runs cloud sessions on your own infrastructure through runner processes you deploy, and it is the unit that sessions are routed to. A session isn't routed to a particular runner, and a requeued or resumed session can run on a different one. Configure every runner in the environment the same way, including any settings that send model requests to Amazon Bedrock or Google Cloud's Agent Platform. Self-hosted environments are in public beta on Team and Enterprise plans.